A pub-quiz generator turns linked articles into trivia rounds. Its developer drafts a tooltip for the link box reading "nobody keeps any record of pages you load," having seen that Claude's page-reading tool is eligible for Zero Data Retention (ZDR).

The tooltip overstates things. The web fetch tool on Claude Platform retrieves the page and returns the fetched content in the API response. The website on the other end has its own rules: publishers might retain request data, such as fetched URLs and request metadata, according to their own policies.

Eligibility has further conditions as well. Restrictions apply to Covered Models, and `web_fetch_20260209` and later versions are not eligible for Legacy ZDR or EFS ZDR by default because of dynamic filtering, Claude's code-based trimming of fetched content. An accurate tooltip says that the site hosting the article might keep a record of the request.